**How to Look Up Deployment Runs in the Claude API Beta**

The Claude API beta's Deployment Runs reference documents two endpoints for reading deployment runs, and both use the `GET` method. The one to call depends on whether you want a list of runs or one particular run.

**To list runs,** send a request to the List Deployment Runs endpoint:

```
GET /v1/deployment_runs
```

**To fetch one run,** use the Get Deployment Run endpoint. Its path extends the list path with one more segment, the placeholder `{deployment_run_id}`, which you replace with the identifier of the run you want:

```
GET /v1/deployment_runs/{deployment_run_id}
```

**To interpret how a run started,** know the vocabulary that Managed Agents uses for triggers. The type `BetaManagedAgentsTriggerType` names what set off a deployment run, and each of its values has a defined meaning.

- When the trigger type is `"schedule"`, the deployment's own cron schedule fired the run.
- When the trigger type is `"manual"`, the run was started by hand, through a session created directly against the deployment.

As an example, suppose that a deployment has a cron schedule and that a developer also creates a session directly against the same deployment. A run fired by the cron schedule is of trigger type `"schedule"`, while the run that the developer started is of trigger type `"manual"`.